Not every Claude API call in a Go application has to go through OpenTelemetry. When a group of calls should skip it, build a separate client for them with OpenTelemetry disabled and send those calls through that client. The Anthropic Go SDK provides an argument-free client option for this purpose, `option.WithoutOpenTelemetry()`:

```go
quietClient := anthropic.NewClient(option.WithoutOpenTelemetry())
```